**Mounting an uploaded receipt in a Managed Agents session**

Suppose a receipt has already been uploaded as `file_011CNha8iCJcU1wXNR6q4V8w` and should appear at `/uploads/receipt.pdf` inside a Managed Agents session's container. One request to the Claude API, authenticated through the `Authorization: Bearer` header, does this:

```bash
curl https://api.anthropic.com/v1/sessions/$SESSION_ID/resources \
    -H 'Content-Type: application/json' \
    -H 'anthropic-version: 2026-10-21' \
    -H 'anthropic-beta: managed-agents-2026-04-01' \
    -H "Authorization: Bearer $ANTHROPIC_API_KEY" \
    -d '{"file_id": "file_011CNha8iCJcU1wXNR6q4V8w", "type": "file", "mount_path": "/uploads/receipt.pdf"}'
```

The operation being invoked is the beta endpoint Add Session Resource, `POST /v1/sessions/{session_id}/resources`.